**curl example for the old tunnel certificate endpoint?**

I'm debugging an existing MCP tunnel integration and want to hit the Admin API by hand to view one certificate.

**Answer:** Set `TUNNEL_ID`, `CERTIFICATE_ID` and `ANTHROPIC_API_KEY` in your shell, then call the Claude Admin API's Get Tunnel Certificate endpoint:

```bash
curl https://api.anthropic.com/v1/organizations/tunnels/$TUNNEL_ID/certificates/$CERTIFICATE_ID \
    -H 'anthropic-version: 2026-10-21' \
    -H 'anthropic-beta: mcp-tunnels-2026-05-19' \
    -H "Authorization: Bearer $ANTHROPIC_API_KEY"
```

The credential travels as a bearer token in the `Authorization` header. This endpoint is deprecated: existing integrations work with the `mcp-tunnels-2026-05-19` header and `org:manage_tunnels` scope during the migration window only, and removal follows. New integrations should use `/v1/tunnels` on the Claude API.